**Credential fields in List Bundle Credentials**

List Bundle Credentials, a beta Claude Tag endpoint of the Claude API, returns credentials as `BetaClaudeTagBundleCredential` objects in its `data` array. In Anthropic's example response, the credential carries eleven fields: `id`, `allowed_hosts`, `auth`, `bundle_id`, `created_at`, `display_name`, `last_used_at`, `path_prefixes`, `read_only`, `type` and `updated_at`. None of them holds a secret, since the endpoint returns no secret.